A job-application coach scans each user message for "http" and, on a match, lets Claude open the linked posting for that one request. The following request drops the ability again. Users who share several postings see slower replies, and the developer notices repeated cache writes.

The ability being added and removed is the Claude API's web fetch tool. Introducing it to a request series that lacked it invalidates the system and messages caches, and taking it away from a series that had it does the same. A single pasted link therefore triggers two invalidations under this design: one when web fetch appears and one when it disappears.

Prompt caching reuses a prefix only while it stays unchanged, so make the web fetch decision once. Either include the tool in all requests of the conversation or leave it out of all of them.